**Q: What if Clinical Trial Forecast's finalize re-run doesn't reproduce the accepted numbers?**

If the re-run differs beyond Monte Carlo error, the skill's `sim_finalize.md` prompt (anthropics/life-sciences) tells Claude to stop and report it in `issues`. The prompt requires a `finalize_log.txt` recording what was computed, from which records, and any discrepancy with `results.json`, and the headline numbers must show none. Claude finishes by returning JSON containing `status`, `pts_overall`, `mc_se`, `n_sims`, `files` (relative paths it produced), a `summary` of at most 200 words and `issues` for anything unresolved. The overall probability in `pts_overall` must equal the value in `results.json` to 3 decimals.